The successful response to Claude Desktop's `GET /api/oauth/usage` request is HTTP `200` with a JSON body that describes the requesting user's limits. An LLM gateway other than a Claude apps gateway serves it. The `limits` list has one entry per limit, and `extra_usage` holds the amounts of the spend limit. This example reports a 5-hour limit, a weekly limit and a monthly spend limit:

```json
{
  "limits": [
    {"kind": "session", "percent": 42, "resets_at": "2027-01-05T15:00:00Z"},
    {"kind": "weekly_all", "percent": 18, "resets_at": "2027-01-11T00:00:00Z"},
    {
      "kind": "spend",
      "group": "monthly",
      "percent": 54,
      "resets_at": "2027-02-01T00:00:00Z",
      "is_active": true
    }
  ],
  "extra_usage": {
    "is_enabled": true,
    "monthly_limit": 50000,
    "used_credits": 27140,
    "utilization": 54,
    "currency": "USD"
  }
}
```